**Q: I've always used Dynamic Client Registration for MCP clients. That's still the recommended way for a new one, right?**

It isn't. Dynamic Client Registration (DCR), where a client registers itself with the authorization server at runtime, is deprecated as of Model Context Protocol (MCP) version `2026-07-28`. New implementations should use Client ID Metadata Documents (CIMD). With CIMD, the client's `client_id` is an HTTPS URL that serves a JSON document describing the client.

Your existing clients can keep DCR as a fallback, tried before they ask the user for a client ID and secret. The fallback applies when two conditions hold: the authorization server doesn't support CIMD, and it allows clients to register at runtime through its `registration_endpoint`.